**Briefing for managers: human-agent teams as Slack runs them**

This briefing summarizes practices from Anthropic's article on Slack's human-agent teams, based on a conversation with Chief Product Officer Jaime DeLanghe.

**Operating model.** Work moves in a cycle of handoffs. Agents powered by Claude in Slack draft, summarize, monitor and prepare. A person then reviews, decides and redirects before passing the work back for the next step.

**What it looks like.** DeLanghe described a Monday that began with a daily briefing built by an agent. Her review queue also held a recap of the prior week's product workshops with flagged escalations, a report on AI developments across the web, briefings for that day's meetings, and an outdated bio she had given an agent to rewrite.

**Context.** Because agents learn only from what they can see, the article recommends public channels as the default; decisions reached in direct messages or private threads are invisible to agents and remain lost to the organization. It also suggests connecting meetings, emails, calendars and document repositories to reduce repetition, and asking agents why a decision was made and how the context has changed, beyond what was decided.

**Routing.** Routine, transactional jobs should go to a general agent, so that nobody has to remember a specialized tool. A help desk ticket is one such job, and a status update built from last week's metrics is another. An agent whose purpose people cannot articulate may be due for retirement.

**Adoption.** Watching a teammate is, the article says, the fastest way to learn a new way of working, so it recommends a company-wide show-and-tell channel. Salesforce has How I Slackbot, a public-by-default channel with thousands of members by DeLanghe's count, where employees trade skills, debugging tips and workflow tricks, and where a sales-process trick can end up reshaping an engineering process.